# Recipe: a tutoring prompt with history, a stop sequence and a finish check

This recipe ports a richer Text Completions call to the Messages API, as the `anthropic` Python SDK 1.x requires now that `client.completions.create()` is removed.

**Starting prompt (0.x).** `HUMAN_PROMPT` and `AI_PROMPT` are the old speaker markers.

```python
prompt = (
    f"You are a patient algebra tutor.{HUMAN_PROMPT} What is a variable?"
    f"{AI_PROMPT} A symbol standing for a number."
    f"{HUMAN_PROMPT} Give me an example.{AI_PROMPT}"
)
```

It was sent with `max_tokens_to_sample=300` and `stop_sequences=["END"]`.

**Ported call (1.x).**

```python
message = client.messages.create(
    model="claude-opus-5-6",
    max_tokens=300,
    stop_sequences=["END"],
    system="You are a patient algebra tutor.",
    messages=[
        {"role": "user", "content": "What is a variable?"},
        {"role": "assistant", "content": "A symbol standing for a number."},
        {"role": "user", "content": "Give me an example."},
    ],
)
answer = "".join(b.text for b in message.content if b.type == "text")
cut_off = message.stop_reason == "max_tokens"
```

**Method.**

1. Lift the instruction preceding the first `HUMAN_PROMPT` into `system=`.
2. Turn the alternating human and AI sections into alternating `user` and `assistant` messages.
3. Rename `max_tokens_to_sample=` to `max_tokens=`, and copy `stop_sequences=` without alteration.
4. Replace `completion.completion` with the joined text of the `message.content` blocks of type `"text"`.
5. Review any branch on `stop_reason`. The values `"stop_sequence"` and `"max_tokens"` survive the port, while a normal completion now reports the new value `"end_turn"`.

**Streaming variant.** Had the original passed `stream=True`, the replacement would be `client.messages.stream(...)`, with the output consumed from its `text_stream`.